**Design note: four things with separate lifetimes on an MCP tunnel**

Cleanup after setting up a Claude Enterprise MCP tunnel involves four objects. Removing one of them does not remove the others.

**The setup token.** This credential lets its holder add or revoke a certificate authority (CA) on the tunnel, and that power lasts until revocation or expiry. Because a running install doesn't need the token, revoke it the moment setup passes. Revocation is an Owner's action, under **Setup tokens** on the tunnel's page.

**The Kubernetes Secret.** A Helm install may have stored the token in a Secret. Delete it first, substituting your install name for `mcp-tunnel` if yours differs:

```bash
kubectl -n mcp-tunnel delete secret tunnel-setup
```

Deletion removes the stored copy and leaves the token unrevoked. On Docker Compose, skip both the Secret and the command.

**The chart value.** `certificates.setupTokenSecret` remains as it is after the Secret is deleted. Later upgrades and syncs succeed without the Secret, so the value needs no edit.

**The CAs.** A CA that a token added outlives the token's revocation. For each setup token, the Owner therefore compares the CA fingerprints printed from the tunnel's installs with the **Certificates** list on the tunnel's page. If the stack sends its traffic through a forward proxy, that proxy's CA isn't expected in the comparison.

A listed CA that nobody recognizes calls for the procedure to revoke an unused certificate, carried out with an Owner. That procedure begins by ruling out an old CA that some install still serves. When the CA remains unexplained afterward, also follow the response for a compromised MCP tunnel. The Owner's revocation of the CA doesn't cancel that step.